Ten minutes into removing a nursery's plant-ordering agent, the developer is still staring at a pod list that won't empty. The sandboxes and their volumes have disappeared, but pods named `cma-egress` remain, and it isn't clear whether to keep waiting.

In an uninstall of self-hosted Claude Managed Agents from Kubernetes, that state means it's time to continue. After stopping the dispatcher and deleting the sandboxes, repeat this command until the sandboxes, their pods, and their volumes are gone:

```bash
kubectl -n cma get sandboxes,pods,pvc
```

Any `cma-egress` pods stay until the final step, which uninstalls both charts and deletes both namespaces with everything left in them:

```bash
helm uninstall cma --namespace cma
helm uninstall cma-server --namespace cma-server
kubectl delete namespace cma cma-server
```